Error codes from 4700 to 4741 are the common Zoom OAuth error codes, according to the partner-built Zoom plugin in Anthropic's knowledge-work-plugins GitHub repository, a Claude plugin for planning, building and debugging Zoom integrations. Someone who needs the details of one particular code is directed to `references/oauth-errors.md` inside the plugin's OAuth skill, which is described as the complete error reference. Both the 4700-4741 range and that pointer come from the skill's troubleshooting page titled "Token Issues", found under the plugin directory at `skills/oauth/troubleshooting/token-issues.md`.